A tutoring app may want Claude Fable 5.2 to notice, during a follow-up question, that its previous answer was wrong. Certain instructions work against this: telling the model that the earlier answer is settled and that its thinking belongs on the new message. Anthropic's tests at `high` effort showed reduced follow-up thinking and far fewer such corrections. An app like this should leave them out, and other products should verify self-flagged mistakes before adopting them. These are the "treat that answer as done" lines offered for Claude Opus 5.5.